A user starting a new Claude chat produces an entry in the Compliance API activity feed at `GET /v1/compliance/activities`. The new conversation is identified by a tagged ID such as "claude_chat_01HX...", held in `claude_chat_id`. For a chat begun inside a project, the project's tagged ID, which looks like "claude_proj_01HX...", goes in `claude_project_id`, a field that is optional. The entry's type is `claude_chat_created`, and its object is `ClaudeChatCreated`.